Dropping a single member from a Zoom Phone monitoring group requires that member's extension ID at the end of the DELETE path: `/phone/monitoring_groups/{monitoringGroupId}/monitor_members/{memberExtensionId}`. Leaving the ID off selects a broader action, since DELETE on `/phone/monitoring_groups/{monitoringGroupId}/monitor_members` removes all monitors or monitored members. The Zoom Phone API separates the two operation IDs by a single letter: the all-members call is `removeMembers`, and the one-member call is `removeMember`.